The Bloomberg Law plugin for Claude includes four retrieval tools:

```
BLAW__docket_get_entries
BLAW__docket_get_filing
BLAW__docket_get_metadata
BLAW__docket_download_entry
```

Three of them have `get` in their names and one has `download`. The plugin's Claude marketplace listing says that users can retrieve docket details and filing information from a collection of federal and state court dockets, reached through Bloomberg Law MCP.